**Q: I turned on sandboxing with `/sandbox` in Claude Code, then opened a different repo and it was off. Isn't that a global switch?**

It isn't. When you pick a mode in the `/sandbox` panel, Claude Code writes `sandbox.enabled` to `.claude/settings.local.json`, which covers the current project only. To sandbox Bash commands in every project, set the key in your user settings at `~/.claude/settings.json`:

```json
{
  "sandbox": {
    "enabled": true
  }
}
```

`sandbox.enabled` is a Boolean that defaults to `false`, which explains the state you found in the other repository. It can go in any settings file (user, project, local, or managed), with limits on project and local settings. A value set in managed settings is the one that applies.